**Worked example: four questions from an engineering organization on Claude Enterprise**

A security lead supports developers who use claude.ai, Claude Desktop, Claude Code, and Cowork under a Claude Enterprise plan. The Primary Owner has enabled the Claude Compliance API, which lets security vendors read the organization's Claude activity. The lead writes down four questions and maps each to an integration.

**"How do our engineers actually build with Claude?"** The lead selects Pi Security. It uses the Compliance API to learn which tasks engineering teams delegate, which workflows they follow, and where security-relevant decisions happen. Pi's agentic application security guidance then reflects real practice and catches risk earlier in the software development lifecycle (SDLC).

**"Which agents run on our machines, and where does AI spend go?"** Origin answers this through endpoint observability for agentic AI, recording each agent on the fleet and what it did. Its integration adds usage from claude.ai and Claude Desktop to the same record, attributed to individual users.

**"Can we see Claude Code and Cowork use per person, next to installed extensions?"** Neo Security fits here. Its console takes in Claude Enterprise conversation content and audit log events and shows use of Claude, Claude Code, and Cowork by user, beside its endpoint view of AI agents, Model Context Protocol (MCP) servers, and extensions.

**"An agent can reach more systems than it needs. How do we reduce that?"** Opal Security shows security and identity and access management (IAM) teams the organization's Claude usage, MCP server connections and API keys included. It narrows what Claude agents can reach by changing entitlements in connected systems before over-broad access becomes an incident.